**How a header command learns what it is authenticating**

A `headersHelper` script (Claude Code v2.1.238 or later) can tell which plugin or marketplace it is producing headers for by reading its environment. Attached to a plugin entry, it finds the plugin's name in `CLAUDE_CODE_PLUGIN_NAME` and the archive's address in `CLAUDE_CODE_PLUGIN_ARCHIVE_URL`. Attached to a marketplace `url` source, it gets `CLAUDE_CODE_MARKETPLACE_URL` and `CLAUDE_CODE_MARKETPLACE_NAME`. The name variable is missing in one case: right after a user adds a marketplace by URL, Claude Code has no name until the first fetch provides it, so `CLAUDE_CODE_MARKETPLACE_NAME` stays unset for that fetch.